**Q: Done with a Managed Agents vault. How do I archive it from Go?**

Call `client.Beta.Vaults.Archive` with the vault's ID. A vault in Claude Managed Agents is the object that holds MCP server credentials for sessions, and its methods sit under the Go SDK's beta namespace:

```go
_, err = client.Beta.Vaults.Archive(ctx, vault.ID, anthropic.BetaVaultArchiveParams{})
if err != nil {
    panic(err)
}
```

The method takes three arguments: the context, the vault ID as a positional value, and a params struct of type `anthropic.BetaVaultArchiveParams`. The struct can be passed empty, as shown. The ID is the `vault.ID` value returned by `client.Beta.Vaults.New` when the vault was created. This snippet discards the first return value and checks only the error.